Kenji is a freelance backend developer who has just moved to a new Mac. He works on Java projects with Claude Code and needs the quickest way to put the Java analysis server on the machine, preferably with the package manager he already uses.

For the jdtls-lsp plugin in Anthropic's claude-plugins-official repository, the macOS installation route is Homebrew. The plugin relies on Eclipse JDT.LS, a Java language server that provides code intelligence and refactoring for `.java` files in Claude Code. Kenji installs that server with one command:

```bash
brew install jdtls
```

The Homebrew package name is `jdtls`, which is shorter than the plugin's own name, jdtls-lsp. Kenji should also confirm that his Mac has Java 17 or later as a JDK, since the plugin requires a JDK and a JRE alone does not qualify.